**Q: When my App Attest app sends a long chat to Claude Fable 5.2, is only the newest message retained?**

No, the earlier messages count too. Claude Fable 5.2 and Claude Opus 5.6 are examples of Covered Models, which require 30-day data retention. When an iOS or macOS app authenticated with App Attest calls one through the Claude API, Anthropic retains the request, including the earlier messages it contains, and also the response.

So if a request carries previous turns of a conversation, those turns are part of what's retained. Declare this retention in two places: your App Store privacy details and your app's privacy policy.